**Why a pull request from your DM isn't under your name**

Most of what Claude Tag does in a one-to-one Slack DM is attributed to you, because the session runs on your claude.ai account. A pull request opened there is different. The repositories Claude can reach are still limited to those connected on your own account, yet the author matches the one on pull requests opened from channels, so the repository's history looks the same either way. That author is the Claude GitHub App.